**I keep hearing about an Anthropic course for scientists. What is it, and how long would it take me?**

You're most likely thinking of AI Fluency for Scientists, a course on Claude Academy that is currently in beta. It is a structured program that teaches scientists how to approach their work in an AI-fluent way. The course contains 40 lessons and takes about 3 hours in total. One thing to know before you start: AI Fluency for Scientists does not award a completion badge, so finishing all 40 lessons won't give you a badge to display.